The cost-reporting script that an IT operations lead inherited is being retired. It reads figures across several organizations in Claude for Government. He flips off the related tenant setting, sees the script's requests get refused, and assumes that the credential is gone for good.

It isn't. The script uses a tenant usage key, the beta key type that reads usage and estimated cost across organizations through the Analytics API. Turning off the **Tenant usage keys** setting for the tenant refuses requests from these keys, but it doesn't revoke the keys themselves.

Two actions work on an individual key. Revoking a key stops it, which is what he wants for the retired script. Rotating a key replaces it, which suits a script that will keep running with a new credential.